**Q: How can I see what Zoom is sending my chatbot, and check separately that the bot can get a token?**

The Team Chat troubleshooting guide in the partner-built Zoom plugin (anthropics/knowledge-work-plugins) suggests one tool for each. For webhooks, log the event, payload and headers in the handler:

```javascript
app.post('/webhook', (req, res) => {
  console.log('=== Webhook Received ===');
  console.log('Event:', req.body.event);
  console.log('Payload:', JSON.stringify(req.body.payload, null, 2));
  console.log('Headers:', req.headers);
  // ... handle webhook
});
```

For tokens, run a `test-token.js` script that calls `getChatbotToken()` from `./utils/auth` and prints only the token's first 20 characters:

```javascript
require('dotenv').config();
const { getChatbotToken } = require('./utils/auth');

(async () => {
  try {
    const token = await getChatbotToken();
    console.log('✅ Token generated successfully');
    console.log('Token:', token.substring(0, 20) + '...');
  } catch (error) {
    console.error('❌ Token error:', error.message);
  }
})();
```